**The RFQ package and the supplier email compared**

Two kinds of supplier-facing document appear in the `supplier-quote-request` skill of the Claude for Manufacturing plugin: the request-for-quote (RFQ) package and the per-supplier email that accompanies it. They share a content check but are labelled by different rules.

| | RFQ package | Supplier email |
|---|---|---|
| Label | Always SENDABLE | SENDABLE or HELD |
| Missing items | Listed outside the package | Can hold the draft |
| Outbound document check | Applied | Applied to every email |

The package never takes the HELD label. The buyer releases it at its own gate, so its header stays fixed:

```
=== SUPPLIER RFQ PACKAGE — SENDABLE ===
```

An email has its own delimiters, and Claude is instructed to emit each one in the reply itself, as a saved file copy is no substitute:

```
=== SUPPLIER EMAIL — SENDABLE — VEND-5133 Example Plating ===
…
=== END ===
```

The email depends on the package for several of its contents. It gives the package title and drawing revision, and tells the supplier that the bid must follow the package's mandated format. It also carries the addressee, a subject with the event reference, the response due date, who to send the bid to, and the technical contact.

What the two have in common is the outbound document check in `shared/secret-config.md`. For emails, each block is read on its own and rejected if it names another supplier or says anything about other bids. A target price also causes rejection, as does any unit price, PO number or total from purchase-order history, or any rate taken from an `MFG_*` variable or the plant profile.